The `anthropic-version` header is sent automatically by the Anthropic TypeScript SDK, with its value set to the API version for that major version of the SDK. A single request can override it through the `headers` option in the second argument:

```typescript
const message = await client.messages.create(
  {
    max_tokens: 1024,
    messages: [{ role: "user", content: "Hello, Claude" }],
    model: "claude-opus-5-6"
  },
  { headers: { "anthropic-version": "My-Custom-Value" } }
);
```

Overriding the header might lead to incorrect types and other unexpected or undefined SDK behavior.